**Our web app lets the browser send a `file_id` that we forward into a Claude Messages request. Files belong to whoever uploaded them, so that's safe, right?**

No, that assumption is wrong. The Files API scopes a file to the workspace it was uploaded in, and not to an end user, conversation or session. Any request made in that workspace can reference the file, and any API key with access to the workspace can reach it.

So if your backend forwards a client-supplied `file_id`, a user who submits the ID of someone else's file in the same workspace gets that file referenced in their request. Never accept file IDs from untrusted sources. For files that must stay separate, put them in their own workspace and access them only with keys scoped to that workspace.